Hobbyists attach spec sheets when asking a 3D-printing shop's quote bot for a price. Asked to add a "my uploads" page, the developer looks for a way to have Anthropic return one customer's files and realizes the app never recorded who sent what.

The Files API keeps no such ownership. A stored file is not scoped to an end user, a conversation or a session; it belongs to the workspace, and any API key with access to that workspace can access every file in it.

The shop's application has to supply the link. At upload time, the backend saves the returned `file_id` next to the customer's account in its own database, and the "my uploads" page is built from that mapping. File IDs stay server-side references: the backend looks them up for the signed-in customer and never accepts one from the customer.